**What triggers `unsupported_charset` when uploading a plugin through the Claude Enterprise Plugins API?**

The charset named in your request's `Content-Type` header triggers it. On an upload or a `validate_archive` request, the API accepts three charsets there: UTF-8, ISO-8859-1, and US-ASCII. If the header names any other, the response is a 400 with `unsupported_charset` in `error.details.error_code`.

Inspect the `Content-Type` header that your HTTP client actually sends. Then either drop the charset from it entirely, since a request with no charset is accepted, or set it to one of the three supported values, and send the request again.